**How to rebuild Anthropic's Claude moderation cost estimate in a spreadsheet**

A small sheet is enough to reproduce Anthropic's estimate of what it costs a social media platform to moderate text with Claude, and you can then replace the assumptions with your own traffic. MTok means one million tokens.

1. **Enter the traffic.** The estimate uses 1 billion posts per month at 100 characters each, or 100B characters.
2. **Convert characters to input tokens.** Divide by 3.5 characters per token. The estimate rounds the result to 28.6B tokens, which is 28,600 MTok.
3. **Compute output tokens.** Multiply the post count by the 3% flag rate, then by 50 output tokens per flagged message. The product is 1.5B tokens, or 1,500 MTok.
4. **Add one price row per model** and multiply across.

| Model | Input price | Output price | Input cost | Output cost |
|---|---|---|---|---|
| Claude Haiku 5.5 | $0.10/MTok | $0.50/MTok | $2,860 | $750 |
| Claude Opus 5 | $5.00/MTok | $25.00/MTok | $143,000 | $37,500 |
| Claude Opus 4.8 | $5.00/MTok | $25.00/MTok | $143,000 | $37,500 |

If your cells match this table, the formulas are right.

5. **Label the sheet as an estimate.** Actual costs might differ. Anthropic based the figures on its batch processing prompt for content moderation, so they describe that prompt in particular.
6. **Add a what-if row.** Claude's moderation response can carry an `explanation` field that says why a message is unsafe. Removing that field reduces output tokens even further, so the output column is the one to revisit if you drop it.